**Q: What host does the Dazzer plugin connect to?**

It connects to graph.dazzer.io. The Dazzer plugin, listed in the Claude plugin marketplace, includes one connection, which is itself named Dazzer, and the listing describes it with the words "Connects to graph.dazzer.io". The plugin's purpose is to link your AI to Dazzer, a memory that you and your team's AI tools read from and save to, and you sign in there with your Dazzer account. Alongside the connection, the plugin includes seven skills that carry Dazzer's rules for using the memory.